The RavenDB MCP diagnostics server in the Claude marketplace comes with 21 tools, and every one of them is read-only. An AI agent uses these tools to inspect a RavenDB cluster that the server has been pointed at, covering areas such as database state, performance state and logs. None of the 21 is a tool for writing.